# How to manage rate limits and members for one Claude API workspace

This guide covers the beta organization endpoints of the Claude API that read and change a workspace's rate limits and its members. In each path, `{workspace_id}` stands for the workspace being managed.

## Work with rate limits

1. Call List Workspace Rate Limits to see the workspace's rate limits:

   ```
   GET /v1/organizations/workspaces/{workspace_id}/rate_limits
   ```

2. Call Set Workspace Rate Limits to change an override:

   ```
   POST /v1/organizations/workspaces/{workspace_id}/rate_limits/{rate_limit_id}
   ```

   This endpoint sets or clears rate-limit overrides for one rate-limit group in the workspace. Removing an override uses the same `POST` call as setting one.

## Work with members

1. See who belongs to the workspace with List Workspace Members, then add someone with Create Workspace Member. The two calls share a path and differ by method:

   ```
   GET  /v1/organizations/workspaces/{workspace_id}/members
   POST /v1/organizations/workspaces/{workspace_id}/members
   ```

2. To act on one existing member, append that member's `user_id` to the path:

   ```
   GET    /v1/organizations/workspaces/{workspace_id}/members/{user_id}
   POST   /v1/organizations/workspaces/{workspace_id}/members/{user_id}
   DELETE /v1/organizations/workspaces/{workspace_id}/members/{user_id}
   ```

   The first line is Get Workspace Member, which retrieves the member. The second is Update Workspace Member, and the third is Delete Workspace Member.

Updates to a member and changes to a rate-limit override both go through `POST` on a path that ends in an identifier, `{user_id}` for the member and `{rate_limit_id}` for the rate-limit call.